**When Helm chart 3 and the reference Docker Compose file first appeared**

Anyone tracing the history of MCP tunnels in Claude Enterprise will find that the reference Docker Compose file and Helm chart 3 were first published together. No published release of either one precedes December 15, 2026. The release issued on that date, which introduced both, is listed under the chart version 3.0.0.